An open-source maintainer publishes a small Python package that lets websites answer questions from uploaded text and footnote each sentence with the passage it rests on. Its README has a table of the Claude API features in use, and the HIPAA column for the footnoting row is still blank.

The footnotes come from citations, which return the exact document passages behind Claude's claims. That feature is eligible for HIPAA readiness, and the applicable endpoint is `/v1/messages`, the Messages API. The package reaches it through the Python SDK:

```python
client = anthropic.Anthropic()

response = client.messages.create(
    model="claude-sonnet-5-6",
    max_tokens=1024,
    messages=[
        {
            "role": "user",
            "content": [
                {
                    "type": "document",
                    "source": {
                        "type": "text",
                        "media_type": "text/plain",
                        "data": "The shop opens at nine. Returns need a receipt.",
                    },
                    "citations": {"enabled": True},
                },
                {"type": "text", "text": "What do returns need?"},
            ],
        }
    ],
)
```

The maintainer enters "Eligible (`/v1/messages`)" under HIPAA. The neighboring zero data retention column reads differently: citations are eligible there too, but restrictions apply to Covered Models.